**Q: I'm new to Claude for Manufacturing. I assumed the Operations page in morning-plant-pulse works out its own totals as it renders. Is that how it goes?**

No, the page code only selects and formats numbers, and it does no arithmetic. In the morning-plant-pulse skill of Anthropic's Claude for Manufacturing plugin, every figure that the Operations page prints is computed beforehand by the compute engine, `scripts/pulse_compute.py`. That engine is a Python script that uses only the standard library, and it runs once per pulse. It reads the plant's export folder, where files can be CSV or XLSX with one table per sheet, and it recognises each file by its header.